Claude Code's "prompt to confirm went unanswered" messages, which can appear when the Fable usage-credits consent prompt is dismissed or closes unanswered, name whichever Fable model the session uses. A session on Fable 5.2 shows text such as `continuing on Fable 5.2` or `Fable 5.2 now uses usage credits`. With Remote Control connected, the two messages containing that phrase can end instead with `Claude stopped here · send a message to be asked again, or switch models`. Before v2.1.257, the `Fable limit reached` message opened with `Fable 5 limit reached`.